The `anthropic_beta_rbac_role` data source, part of the public beta Anthropic Terraform provider, exposes five read-only attributes for an RBAC (role-based access control) Role: `id`, `display_name`, `source`, `created_at` and `updated_at`. Four of them are Strings. The exception is `source`, which has the type Attributes and carries a nested schema describing whether the role is built-in or custom.

```
created_at    (String)
display_name  (String)
id            (String)
source        (Attributes)
updated_at    (String)
```